**Chain 4's build note in claude-for-manufacturing**

The build note for Chain 4 (breakdown to next report) of the claude-for-manufacturing plugin sets two requirements. First, the `breakdown-diagnosis` skill must emit its downtime record "in exactly the shape `daily-production-report` consumes, with no transformation step in between". Second, the schema is to be defined before either of the two skills is built. The downtime record contract, `downtime-record.md`, exists to satisfy this note and calls it unusually direct.